**Lifting plan mode right after a test run**

An agent has called `run_tests`, and the operator now wants to permit file edits. On Claude API models with preserved thinking, such as Claude Sonnet 5.6, the top-level system prompt stays unchanged. First send the `assistant` message with its `thinking` block (possibly `"thinking": ""` plus a `signature`) and `tool_use` block. Next comes the `user` message with the `tool_result`. The instruction goes last, on a model that accepts system messages:

```json
{ "role": "system", "content": "Plan mode is off. You can edit files." }
```

Claude treats this `role: "system"` message as coming from the operator.